Messages should never be dropped from a history unless a summary exists to replace them. A Claude API application verifies this by reading the response's `stop_reason`: `"compaction"` means that the block is there, and every other value means that no summary was produced. In the second case the request is treated as failed, the complete history stays in use unchanged, and another attempt can be sent because nothing is pending. This check governs the result of every background compaction request (beta).